The **Run directly on this Mac** switch in Claude Science is absent on an Apple silicon Mac that can't run the default virtual machine, such as one on macOS 13. With Claude desktop app version 19.39161 or later, the chat offers to run code directly instead, a mode in which files are less protected than in the virtual machine. To undo that choice, turn off **Let Claude Science run code on this computer**. If code doesn't run on macOS 13, update to macOS 14 or later to use the virtual machine.